Warp's recommendation for verifiable domains is to build the verification harness first and then let the self-improving agent tune against it. A self-improving agent, in Warp's pattern, is one whose skill file is refined over time by a separate improver agent. The Warp team lays out the cycle in four steps: generate a reference corpus, compare output to the reference, fix, and repeat.